A list of applicable regulations written at first setup reflects how the company operated at that moment, and a later AI use case may reach beyond it. New affected populations (children or EU data subjects, for example) or new decision types (hiring or creditworthiness, for example) can fall outside the list. When that happens, Claude sets the saved `## Regulatory footprint` aside and works out the regimes afresh from the company's operating jurisdictions and the decision type. The comparison is called the "footprint freshness" pre-check, and it begins Step 3, regulatory classification, of the `aia-generation` skill in Anthropic's claude-for-legal repository.